A refusal recorded in a model gateway's log can explain why all turns are failing on a self-hosted Claude Managed Agents server. Picture a team that has confirmed the gateway's address and credential and then finds entries showing that the gateway turns down part of each request. The change belongs on the gateway side: the team brings it in line with the model gateway requirements for self-hosted Claude Managed Agents.